A utility-bill tracker sends different jobs to different Claude models. When a few bills from one supplier can't be read, the developer suspects that a model lacks PDF ability and starts building a lookup table.

No such table is needed, since every active Claude model supports PDF processing. The supported list includes `claude-fable-5-2`, `claude-mythos-5-2`, `claude-opus-5-6`, `claude-sonnet-5-6`, `claude-haiku-5-5`, `claude-haiku-4-5-20251001` and `claude-opus-4-5-20251101`, among others.

The files deserve the closer look. Claude works with any standard PDF, but the format requirement excludes passwords and encryption. If that supplier locks its bills, the tracker has to obtain an unprotected copy before placing it in a `document` block. Request limits also apply: 600 pages, or 100 with a context window under 1M tokens, and 128 MB on the first-party Claude API.